**What to log when verifying workload authorization grants**

A token endpoint that accepts workload authorization grants (the short-lived JWTs Anthropic sends for Claude Managed Agents agents; beta, by request) is easier to operate when its logs follow the verification rules.

**One rejection reason per check.** No access token may go out until ten checks have run, which gives a ready list of labels:

| Label | Input |
| --- | --- |
| issuer | `iss` |
| signature | `kid`, `alg` |
| type | `typ` |
| audience | `aud` |
| time | `nbf`, `exp` |
| resource | `resource` parameter |
| account | `aud_tenant`, if used |
| caller | the customer's policy |
| scope | `scope` parameter or your default |
| replay | `jti` |

**The agent's identity.** Record `iss` and `sub` together, because that pair is what identifies an agent. A `nickname` such as `Ticket triage` may help a person reading the log, but authorization must never depend on it.

**The grant ID.** Writing `jti` to a log is useful for tracing, yet the replay check needs an actual lookup at request time: if a grant with that `jti` was accepted before, the server issues nothing.

**Tenant mismatches.** If you adopt the optional comparison of the `tenant` claim with the customer, log its failures separately from `iss` failures. With Claude Managed Agents, each customer has a unique issuer URL, so the exact `iss` match already points to one customer. The `tenant` comparison is worth considering because some other issuers cover many customers and separate them by that claim.